"What hostname should we pick, and what do we call this thing?" The question opens a planning chat at a ski-resort booking company that wants Claude agents to use its private lift-pass MCP server.

With MCP tunnels on Claude Platform (research preview, access must be requested), only the name is theirs to choose. An organization admin opens the **MCP tunnels** page in the Claude Console, clicks **New tunnel**, and enters a name in the **Create tunnel** dialog box. The name is required. It identifies the tunnel in the list, on the detail page, and in the agent MCP server picker, so a label like "lift-pass-prod" helps whoever later attaches servers to an agent.

The domain is assigned automatically and has the form `abcd1234.tunnel.anthropic.com`. Clicking **Create tunnel** provisions the tunnel and opens its detail page.